# Reply to a ticket: "Our Claude Enterprise token totals went up after the switch"

Thanks for the two exports. The higher number is expected, and here is what lies behind it.

Your integration used an Analytics API key against `/v1/organizations/usage_report/messages`. That endpoint and `/v1/organizations/cost_report` aren't available to Claude Enterprise organizations, so moving to the Usage and Cost Analytics API (beta) was the right step.

The old usage report skipped some Claude products, among them Cowork, text chats in Claude, and Claude Code in the terminal. The Analytics API counts them, so its totals can exceed the old ones for the same dates.

You also asked about rows where `model` is `null`. Code execution appears that way: the legacy usage report didn't include it, and the new API lists it as usage rows with `model: null`. The `requests` field on both endpoints and `total_tokens` on usage rows are new as well; the legacy API had no request counts.

Your workspace column is empty for a different reason. With an Analytics API key, `workspace_id` and `api_key_id` both come back `null`. The change in which the default workspace starts showing its real `workspace_id` instead of the legacy `null` doesn't apply to your Claude Enterprise integration.

For your second exporter, which hasn't moved yet: keep its key and its `anthropic-version` header, and add `anthropic-beta: analytics-usage-cost-2026-08-24` to each request. `starting_at`, `ending_at`, the `[]` array suffix, the pagination fields, and the token and cost field names keep their spelling.